A user who wants to check or manage corporate spend, cards, team data or accounting data from inside Claude can do so through the Claude marketplace listing for Pliant. Whatever the user queries or manages stays within their existing Pliant permissions. The product behind the listing, Pliant, is a platform for corporate cards and spend management.